**Q: Is plain HTTP allowed for the links an MCP server sends when it needs the user to visit a page?**

Outside development, use HTTPS. The Model Context Protocol 2026-07-28 specification says that servers requesting elicitation SHOULD use HTTPS URLs for non-development environments. Elicitation is how a server asks the user for something through the client, and its URL mode directs the user to an external page. The recommendation is a SHOULD, and it doesn't extend to development environments.

URL mode carries interactions involving passwords, API keys, access tokens and payment credentials. In the pattern for collecting such data, the server directs users to a secure web page served over HTTPS, where they enter credentials directly.